Amara, a platform engineer at a university, wants to retire a set of course-formatting instructions that Claude no longer needs. She tries to remove it through Terraform, and Terraform refuses.

The refusal comes from `deletion_protection`, a boolean on the `anthropic_beta_skill` resource of the Anthropic Terraform provider. The resource manages a Claude skill, a directory of files with a `SKILL.md` at its root. The setting controls whether Terraform refuses to destroy or replace the skill, and it defaults to `true`. Destroying or replacing a skill deletes every published version of it.

Amara needs two steps in order. First she adds this line to the resource and applies that change:

```terraform
deletion_protection = false
```

Only after that apply can she destroy the skill. The same sequence holds for a change that replaces the skill rather than destroying it.